# Worked example: three tickets about managed MCP servers in Claude Desktop

An administrator who maintains managed MCP servers for Claude Desktop receives three tickets. In each one, the cause lies in how Claude Desktop and the server's identity provider, the OAuth service where users sign in, deal with each other.

**Ticket 1: the browser shows `AADSTS9010010`.** This Microsoft Entra error can also appear in `main.log` on the user's device. Claude Desktop takes the URL that the MCP server publishes about itself and sends it as the OAuth `resource` parameter. Microsoft Entra ID refuses any `resource` that isn't an Application ID URI of the API whose scopes are requested. Two fixes exist: register that URL as an Application ID URI in Microsoft Entra ID, or set **Omit resource parameter** to **On** for the entry. The administrator registers the URL.

**Ticket 2: `main.log` names a rejected referrer host.** Comparing that host with the provider's authorization URL shows two different hostnames, so the provider is completing sign-in from a second host. The administrator copies the hostname into **Additional redirect referrer hosts** (`oauth.additionalRedirectReferrerHosts`).

**Ticket 3: the server shows as connected, yet its tool calls fail.** The user was never asked to sign in again. The log contains this text, with `invalid_request` as its `reason`:

```text
mid-session refresh did not rotate
```

Here the identity provider refused a token refresh. Claude Desktop treats this kind of OAuth error as temporary, so it goes on retrying and shows no sign-in prompt, which explains why the server still looks connected. The administrator opens the identity provider's sign-in log, finds the refused request, and corrects what the log reports about it.